**Set `replaceBuiltInOptions` to `true`. How do I check it worked?**

Start a new Claude Code session and run `/model`. Once the `modelPicker` key in your managed settings has `replaceBuiltInOptions` set to `true`, the picker shows the **Default** row, rows from your `options` list such as **opus**, and any other model the session is using.

So a row you didn't list is not always a sign of failure. **Default** appears even though it isn't in your list, and a model outside your list appears when the session is using it. The check only covers what the picker displays: users can still select a hidden model by its ID, for example with the `--model` flag.